`openSprints()`, `closedSprints()` and `futureSprints()` are the sprint functions of JQL, Jira's issue search syntax, according to the jira-api skill in `anthropics/claude-tag-plugins`. Its JQL reference also names functions for issues and for versions, shown below. In the arguments, `PROJ` is a placeholder project key and `PROJ-1` a placeholder issue key.

```
openSprints()   closedSprints()   futureSprints()
linkedIssues("PROJ-1")   issueHistory()   watchedIssues()
votedIssues()   parentEpic("PROJ-1")
latestReleasedVersion("PROJ")   unreleasedVersions()
earliestUnreleasedVersion("PROJ")
```